**Fallback state and follow-up turns**

Fallback state is the part of client-side fallback on Claude Platform that governs turns after a refusal. Once a second model has answered the request that the first model declined, the fallback state keeps follow-up messages going to that second model. As an example, if Claude Sonnet 5.5 declined and client-side fallback got its reply from `claude-sonnet-5`, the fallback state is the reason the next messages also reach `claude-sonnet-5`. It is specific to client-side fallback; server-side fallback relies on sticky routing instead.